A graduate student in clinical research is new to protocol writing and wants to know which parts of the document the early drafting stage covers. The clinical-trial-protocol skill in the anthropics/healthcare repository shows this in the example completion summary for Step 2 (Protocol Foundation):

```
Sections Completed (1-6):
  ✓ Section 1: Statement of Compliance
  ✓ Section 2: Protocol Summary (Synopsis, Schema, SoA)
  ✓ Section 3: Introduction (Rationale, Background, Risk/Benefit)
  ✓ Section 4: Objectives and Endpoints
  ✓ Section 5: Study Design
  ✓ Section 6: Study Population (Inclusion/Exclusion Criteria)
```

SoA stands for Schedule of Activities. In this example the foundation moves from the compliance statement and summary, through the reasons for the trial and its goals, to the design and the rules for who may take part. A title page comes before these six sections.